A freelance developer has a chat bot in development and needs Zoom to start sending it events, first while she builds and later on the client's live site. The Team Chat webhook guide in the Zoom plugin, a partner-built Claude plugin, describes a one-time setup in two steps. First, she configures the Bot Endpoint URL, the address that receives Zoom's webhook POST requests, in Zoom Marketplace. The guide shows an ngrok HTTPS URL for development, `https://abc123.ngrok.io/webhook`, and the developer's own domain for production, such as `https://yourdomain.com/webhook`. Second, she verifies the endpoint: Zoom sends a validation request when the URL is saved, so her server has to be ready to answer it at that moment. After setup, each event follows the runtime path of user action, Zoom webhook, her handler and a response.